**`claude project purge`**

`claude project purge [path]` is a Claude Code command that was added in version 2.1.126 (May 1, 2026). It deletes all of the state that Claude Code keeps for a project: the transcripts, the tasks, the file history and the project's config entry. The command supports four flags: `--dry-run`, `-y` (long form `--yes`), `-i` (long form `--interactive`) and `--all`.

```
claude project purge [path]
claude project purge --dry-run
```